**My Zoom app is configured and the webhook is live. What actually kicks off the media stream?**

Realtime Media Streams (RTMS) must be started for each meeting, webinar or session, and the method depends on the product. The RTMS quickstart in the Zoom plugin for Claude lists the options. Meetings and webinars can start RTMS from the Zoom client, the REST API, the Zoom App SDK, or autostart in zoom.us settings, and their webhook events are `meeting.rtms_started` and `webinar.rtms_started`. Video SDK sessions start it from the Video SDK client or the REST API, with the event `session.rtms_started`. Zoom Contact Center Voice follows its own product-specific RTMS flow and events.